`CMA_RISK_DETECTION__RETENTION_AGE` is the environment variable for the setting `risk_detection.retention_age` in self-hosted Claude Managed Agents. The setting has no default value. Until you give it one, your database keeps reviews from risk detection (the feature that flags risky agent sessions) with no expiry, even for sessions you've deleted. Set it and apply the change to have reviews and past checks deleted after some time, which can't be undone. On Docker Compose and Kubernetes, set it in the settings file and not as a variable.

```yaml
risk_detection:
  retention_age: 672h
```